**If I leave `display` out of the `thinking` parameter, what do I get back? I remember always seeing a summary.**

Your memory matches the older models. On Claude 4.6 and earlier models, the Claude API defaults `display` to `"summarized"`, so each `thinking` block's `thinking` field holds a summary. On Claude 4.7 and later models and on Claude Mythos Preview, the default is `"omitted"`, which leaves that field empty.

To see summaries from a newer model such as Claude Sonnet 5.6, request them:

```json
{
  "model": "claude-sonnet-5-6",
  "max_tokens": 16000,
  "thinking": {"type": "adaptive", "display": "summarized"},
  "messages": [{"role": "user", "content": "Compare two ways to shard a user table."}]
}
```

If you stay with the `"omitted"` default, pass the empty blocks back anyway.